**I wrote two sentences saying we don't sell user data. Is that enough of a privacy policy for a local connector in the Claude Connectors Directory?**

No. Those sentences touch only one of the topics that the Connectors Directory requires. For a local connector, meaning an MCP server that isn't internet-hosted, the privacy policy must cover five things:

1. Data collection practices
2. Usage and storage
3. Third-party sharing
4. Data retention
5. Contact information

An incomplete policy results in immediate rejection, the same as having no policy. Expand your text until each of the five topics is addressed. Local servers reach the directory inside a plugin, since standalone MCP Bundles (MCPB) are no longer accepted.